**Q: If I call the Zoom plugin's meeting-creation helper with just a topic and a start time, what kind of meeting do I end up with? I'd also like to turn the waiting room off for some meetings.**

A: `createMeetingForUser`, from the Zoom plugin's "User and Meeting Creation Chain" use case in Anthropic's knowledge-work-plugins repository, falls back to meeting `type` 2 (Scheduled), `duration` 60 and `timezone` 'UTC'. Its default settings are shown here:

```javascript
settings: {
  host_video: true,
  participant_video: true,
  join_before_host: false,
  mute_upon_entry: true,
  waiting_room: true,
  ...meetingInfo.settings
}
```

Because `meetingInfo.settings` is spread last, anything you put there overrides the matching default. To drop the waiting room, pass `settings: { waiting_room: false }` in `meetingInfo`, and the other four defaults stay as they are.